Claude Sonnet 3.5 models stopped serving requests on October 28, 2025, the date Anthropic retired them. From then on, all requests to these models returned an error. Their deprecation had been announced earlier, on August 13, 2025. Claude Sonnet 3.7 was the subject of a different notice on October 28, 2025: Anthropic announced its deprecation that day.